**Q: Steps to add a Databricks connector for my whole Claude organization?**

A Claude organization owner does this. First, a Databricks workspace admin must turn on Managed MCP Servers on the workspace Previews page and, if the workspace restricts incoming IP addresses, allow Claude's. Then the owner follows these steps in Claude:

1. Go to Organization settings > Connectors.
2. Click "Add" (or "Add connector") and choose the custom option. If "Web" and "Desktop" appear, select "Web."
3. Enter the integration URL for your Databricks workspace.
4. Name the integration.
5. Follow any prompts to finish.

Each Databricks server (Functions Server, AI Search Server, Genie Agent Server) is added separately, so repeat the steps for each one and consider giving each a unique name.